**New here. How do I get Claude to listen to me in the browser or the desktop app? I can't find where to start.**

You want voice mode, a beta feature on all Claude plans. The steps are the same on the web and in Claude Desktop:

1. Log in to your Claude account and open a new chat.
2. Select the sound wave symbol in the lower right corner of the chat window.
3. Begin speaking. Your words fill the chat input automatically.
4. Finish your prompt, and Claude responds to carry on the conversation.

Voice mode stays on until you click "Stop" in that same corner.